# Side by side: create and update rules for `injection_location`

In Claude Managed Agents, an `environment_variable` vault credential (not supported with self-hosted sandboxes) gives the sandbox a placeholder and substitutes the real secret at egress. Its optional `injection_location` object, `{header: bool, body: bool}`, sets which parts of the request get the secret. A missing field means one thing on create and another on update.

| Payload | API create | API update |
|---|---|---|
| `{"header": true}` | Header only, since `body` defaults to `false` | `header` is on and `body` keeps its value |
| `{"body": false}` | 400, since `header` defaults to `false` and nothing is enabled | `body` is off and `header` keeps its value; 400 if `header` was already off |
| `null` for the object | 400 | 400 |
| `null` for `header` or `body` | 400 | 400 |

**Create fills gaps with defaults.** With the whole object left out, both locations are enabled, which is the widest setting. Supplying the object turns every unnamed field to `false`.

**Update merges.** Each field you send replaces its stored value, and the other field is untouched. A session that is already running applies the change on its next operation.

**Both operations share two limits.** At least one location has to remain enabled, and an explicit `null` is never accepted. Omit the object or the field instead.

**The Console starts from a different default.** A credential created there is header-only. An API that expects its key in a form or JSON field therefore receives the literal placeholder and replies with its own authentication error. Tick body injection in the Console form, or `POST` the credential with:

```json
{"injection_location": {"body": true}}
```